By default the model is not offered `javascript_exec`, `file_upload`, `read_network` or `read_console` from the beta browser toolset (`browser_toolset_20260801`) in the Anthropic TypeScript SDK. Switching one on, or switching any member off, takes an entry keyed by member name with an `enabled` boolean. Enabling `file_upload` or `javascript_exec` has a precondition: the toolset needs a `confirm` callback, which is asked before every call. These entries belong to the `configs` option, given here to your driver class `MyBrowser`:

```ts
new MyBrowser(backend, { configs: { javascript_exec: { enabled: true } }, confirm });
```